Yusuf ran two Claude Code jobs yesterday. He sat through the first, a small bug fix, reading each step. The second ran for hours while he was at his daughter's recital. This morning he is about to give both the same quick skim before merging.

The Claude Academy course Claude Code in Action sets a rule for this: verify unsupervised runs in proportion to how little you watched them. The bug fix had his attention throughout, so it needs less checking afterward. The long run had none, so it deserves the larger share of his review time. For future unattended runs, Yusuf can also use hooks, the Claude Code feature that enforces rules, to gate turns on real test results.